**Q: Our older integration sets a thinking token budget by hand. Can I keep doing that when I move to Claude Opus 5.6?**

No. What you're describing is extended thinking, the manual mode on earlier Claude models in which `thinking.type` is set to "enabled" and `budget_tokens` supplies the budget. That mode is deprecated on Claude Opus 4.6 and Claude Sonnet 4.6, and later models do not accept it. Claude Opus 5.6 is one of those later models.

Remove the manual configuration as part of the move. Claude Opus 5.6 uses adaptive thinking, always on, where the model decides how much to think and the effort parameter steers it. Effort is therefore the setting to adjust in place of `budget_tokens`.